**Q: I'm new to the Claude API's federation setup. How do I register a new federation issuer for my organization, and how can I see the ones that already exist?**

Both operations use one path, `/v1/organizations/federation_issuers`, and the HTTP method decides which one runs:

```
POST /v1/organizations/federation_issuers
GET  /v1/organizations/federation_issuers
```

Sending **POST** calls Create Federation Issuer. Sending **GET** calls List Federation Issuers. Neither path contains an issuer ID.

Each call needs an OAuth access token with the `org:admin` scope, which comes from `ant auth login --scope org:admin` or from a workload identity federation rule. Admin API keys are not accepted for creating or for listing. These endpoints belong to the Federation part of the beta organization reference.